**Q: Do I call `$.state.get` and `$.state.set` myself in a Claude Code mod, or is there a tidier way to wire up a counter?**

Three helpers from `claude-code` make those calls for you. `atom` gives a value its name and default, `read` returns the current value, and `update` writes a new one:

```javascript
import { atom, read, update } from 'claude-code'

// Top of the module
const count = atom({ plugin: 'hello-tabs', key: 'count' }, 0)

// Inside the ui.render hook
const n = await read($, count)

// In a Button
onPress: () => update($, count, (value) => value + 1)
```

Since the `ui.render` hook read `count`, Claude Code runs that hook again whenever the button writes the value. Remember to declare `count` in the mod's type declaration file too.